**Q:** Admin here. How do I stop embedded videos from playing in users' decks on Claude Desktop on third-party (3P)?

**A:** Videos on slides are on by default in Claude Desktop 20.3155.0 or later, where decks can play them from YouTube, Vimeo, Loom, and Google Drive. Turn them off by setting `artifactsEmbeddedVideosEnabled` to `false`:

```json
{
  "artifactsEmbeddedVideosEnabled": false
}
```

A slide then links to the video instead of playing it. Update your devices to Claude Desktop 20.3155.0 or later before you set the key, because an earlier version doesn't recognize it.